**My normalizer reads `project_id` from every claude.ai project listing, and it comes back empty for Compliance API results. Did I get the field wrong?**

Yes, the name changes with where you pull the list from:

| Where the list comes from | Where the project ID is |
|---|---|
| Claude Enterprise Analytics API | `project_id` |
| List projects in the Compliance API | `id` |
| Export CSV on claude.ai's spend by project or tag page | **Project ID** column, when you group by project |

Map each one separately before passing IDs to the project tag endpoints (beta, header `ce-project-tags-2026-10-09`). The Compliance API call needs `read:compliance_user_data`, which can read every chat, file, and project, so keep that scope off your tagging key.